The owner of a real-estate listing generator has stayed on Claude Opus 4.5 on the assumption that an older model has the lower rate. The price list shows the reverse. Claude Opus 4.5 costs $5 per million input tokens and $25 per million output tokens. Its recommended replacement, Claude Opus 5.6, costs $4 for input and $20 for output per million tokens.

The Batch API offers a second saving, since its requests are 50% off on both input and output. A nightly job of one million input tokens and one million output tokens costs $30 at Claude Opus 4.5 base prices and $15 through the Batch API. A fair comparison should recount tokens, because the tokenizer introduced with Claude Opus 4.7 fits fewer words into the same number of tokens.